**Carrying work from your own computer over by hand**

A graduate student builds simulation code with Claude Code on her lab workstation. She has never connected those sessions to anything online, and now she'd like Claude to manage the remaining experiments as a running list of tasks.

Claude Code Projects, in public beta, suits that: a project is one conversation in which Claude starts a thread per task. Her session runs on her own machine and shows no **Move to project** option. In that situation the manual route applies if either of two things is true: she doesn't use Remote Control, which connects a local session, or the **Require trusted devices** setting is on for her account.

She starts a new project or opens an existing one. Then she either describes the session's work in the project conversation, or pushes the session's branch, adds its repository to the project, and tells Claude the branch name.